**The Claude Cookbook recipe "Prompting Claude for JSON mode"**

"Prompting Claude for JSON mode" is a Claude Cookbook recipe, published March 3, 2024, whose Python examples run on the legacy model `claude-haiku-4-5`. It covers four prompting techniques for getting JSON from Claude without constrained sampling. String parsing extracts the JSON from the surrounding reply text. Prefill, a partial assistant message that ends the request, removes the preamble; only Claude Haiku 4.5 accepts it, and current models return a 400. A stop sequence removes text after the JSON. XML tags around each JSON output make the results easy to collect when a prompt is more complex.